**No link offer and no explanation**

If an organization that the company needs is never offered for linking, and nothing on screen says why, contacting support is the next step. This applies on Claude Platform, in the same prompts that collect each organization's type of use and ask whether the organization processes PHI (protected health information). Those prompts are the Verification Portal's setup flow for Enterprise Frontier Safeguards (EFS), the beta program that Anthropic opens to approved companies.